**Areta: Conversations as Memories for Claude**

Areta is a plugin listed in the Claude marketplace at claude.com/marketplace/plugins/areta, where it carries the tagline "Bring your real-life context to Claude." Its raw material is conversation from the user's own life. According to the listing, Areta takes conversations captured with the user's wearable and turns them into memories, the listing's word for what a person can later return to and build on.

Once Areta is connected to Claude, the listing says, a user can do three kinds of things with those memories. The first is recall, which means finding out what was said. The second is connection, in which ideas that came up in separate conversations are linked to one another. The third is production, where past discussions become useful drafts and next steps.

Search in Areta covers two sets of material. A user can look through their own memories, and they can also look through memories that have been explicitly shared with them. The word "explicitly" is part of the listing's description of that second set, so the stated scope of a search is the user's own memories plus those explicitly shared memories.

Supporting transcript excerpts accompany this search. A transcript excerpt is a portion of the written record of a conversation, and the listing presents these excerpts as the way to check the details of what a search finds.